**Suppose someone starts balance validation in the TRES Finance plugin while collection is still going. Has anyone thought about stopping that on the validation side?**

The idea is written down, though only as part of a future enhancement. The `tres-data-collection-commit` skill in anthropics/claude-plugins-community outlines a wait-for-completion feature, not implemented in v1, that would hold until a commit (an on-chain data collection run in Tres Finance) finishes. It names a companion guard as "the other half of that story." The guard would sit inside the `tres-asset-balance-validation` skill, which cross-checks collected balances against DeBank, and it would either refuse to run or give a warning while a commit is still in progress.